**Cross-provider mapping of MCP sampling hints**

Model hints in Model Context Protocol (MCP) sampling are a server's suggestions for which LLM should produce a requested completion, and a client MAY map them to equivalent models from a different provider. A hint of `claude-3-sonnet` therefore does not guarantee a Claude model. If the client has no access to Claude models but does have Gemini, it might map that hint to `gemini-1.5-pro` based on similar capabilities. Sampling is deprecated as of protocol version `2026-07-28`.